A consultant wrote an operations checklist for one client's private Claude-to-tools connection, built on Claude Platform. Her next client, a furniture-restoration franchise, uses Claude Enterprise and asks whether it can simply adopt that checklist for removal and incident handling.

It shouldn't copy it over, because Claude Enterprise has its own steps for these MCP tunnel tasks. Three jobs have separate Claude Enterprise procedures: tracking expiry dates, responding to a compromised MCP tunnel, and removing an MCP tunnel.

The consultant's existing checklist describes MCP tunnels on Claude Platform, which are in research preview with access requested at claude.com/form/mcp-tunnels. There, a teardown means stopping the stack, archiving the tunnel in the Claude Console's **MCP tunnels** list and deleting the stored credentials. For the franchise, she looks up the Claude Enterprise guidance for each of the three jobs and writes a second checklist from it.